Clicking **Continue with Claude** while adding a connector takes the browser to that connector's authorization endpoint, with `idp_hint=claude` among the query parameters. In the beta for signing in with Claude, such a request looks like this:

```text
https://auth.example.com/authorize?response_type=code&client_id=CLAUDE_CLIENT_ID&...&idp_hint=claude
```

Claude is the OAuth client here, asking for access to the person's account with your product. The `client_id` is therefore the one by which your server knows Claude, and your own OAuth app's client ID doesn't go in that parameter. The example writes the value as the placeholder `CLAUDE_CLIENT_ID`.